**Q: Brand audit results are stuck in a Claude chat. Can they go to our tracker without me copy-pasting?**

Yes, provided Asana or Linear is connected. Claude can then turn each high-confidence finding from a brand audit in Claude Cowork into a task containing the filename, the rule and the fix, so the work ends up in your team's tracker. High-confidence findings are the ones Claude rated "high" in its violation list. With Asana, a follow-up prompt looks like this:

```
Create an Asana task in the Brand Compliance project for every high-confidence violation, assigned to the asset owner, with the filename, the guideline, and the corrected value in the description.
```